Someone building a property-management portal wants Claude to work through a maintenance backlog on its own. His whiteboard holds a tangle of boxes for prompts, a place to run things, job records and a message feed, with no clear order.

Claude Managed Agents (beta) sorts those boxes into four core concepts:

- **Agent:** the model, system prompt, tools, MCP servers and skills.
- **Environment:** the configuration for where sessions run.
- **Session:** a running agent instance inside an environment, doing a specific task.
- **Events:** messages passed between the application and the agent.

The build order follows from them. First he creates an agent, then he sets up an environment, then he starts a session, and finally he streams the agent's responses. In his portal, triaging the backlog is the session's task, and the streamed responses feed his progress view.